Thirty days is how long a resolved known issue article should remain published, so that customers still searching for the old symptoms can find it. Before that point, the article's status has to be kept up to date, and once the fix ships the page should be revised and marked resolved. The stated reason for this care is that a stale known issue article erodes trust faster than anything else. These rules appear in `/kb-article`, the knowledge base drafting skill of Anthropic's customer-support plugin in the knowledge-work-plugins repository.